**Four union constructors removed in Claude Go SDK v2**

The following beta constructors do not exist in v2 of the Claude Go SDK (API version `2026-10-21`):

- `BetaManagedAgentsEventParamsOfUserInterrupt`
- `BetaManagedAgentsMultiagentRosterEntryParamsOfBetaManagedAgentsMultiagentSelfs`
- `BetaManagedAgentsCredentialNetworkingParamsOfUnrestricted`
- `BetaOutputBehaviorParamOfCreateNew`

Each one accepted only the type argument, and required type fields with a single possible value are now constants. The replacement is to set the union's field to a pointer to the empty struct:

```go
anthropic.BetaManagedAgentsEventParamsUnion{
	OfUserInterrupt: &anthropic.BetaManagedAgentsUserInterruptEventParams{},
}
```